A trivia game generates questions about recent events, and its developer assumed that the most expensive Claude model would also know the latest news. Price turns out to be the wrong column to read.

The relevant figure is the reliable knowledge cutoff, the date through which a model's knowledge is most extensive and reliable. Claude Opus 5.6 and Claude Sonnet 5.6 have a cutoff of October 2026. Claude Fable 5.2, Claude Mythos 5.2 (restricted to verified organizations) and Claude Haiku 5.5 have a cutoff of June 2026, four months earlier.

For a round about September 2026 that relies on the model's own knowledge, Claude Opus 5.6 or Claude Sonnet 5.6 is the better fit. If the developer prefers Claude Fable 5.2, Claude Mythos 5.2 or Claude Haiku 5.5, the facts from after June 2026 should be supplied in the prompt.